A plant's morning production report can be built by a skill in Anthropic's Claude for Manufacturing plugin. Six things go on it: how output compared with plan per line, cell and product; OEE (overall equipment effectiveness) split into its three components of availability, performance and quality; downtime ranked twice, once by minutes and once by frequency; dollar figures for scrap and downtime, with the assumed rate stated; what moved week over week; and which exceptions need a decision today. The skill is `daily-production-report`, found in the anthropics/claude-plugins-official repository on GitHub.